A company whose numbers live in Snowflake, Databricks, ClickHouse, BigQuery, or Amazon Redshift can have Claude build dashboards from them once that warehouse is connected. Data held in another app connected to Claude works too, such as opportunities in Salesforce. Connecting the data to ask about is the first step in Claude Data and comes before creating a dashboard or any other format.